Voided attempts, in Anthropic's coding benchmark on Claude Managed Agents, are attempts counted as failures because the evaluation could not confirm that its safety checks saw every step. They fell only on the configurations with Claude Haiku 5.5 subagents: 72 of 2,010 with the delegation prompt. That configuration's gap to Claude Opus 5.5 alone at `medium` was 4.2 points. Rerunning its part of the affected run gave 3.6, and leaving out attempts stopped by a safety check or voided, on both sides, gave 1.7. The evaluation's rules explain part of the loss, but not all.